**`AuthorityKeyIdentifier` on the tunnel proxy's server certificate**

`AuthorityKeyIdentifier` is an extension that must be present on the server certificate which the MCP tunnel proxy presents during inner TLS. It has to match the `SubjectKeyIdentifier` of the certificate authority (CA). In addition, a CA registered with the tunnel must have signed the server certificate directly, with no intermediates. Both rules concern teams that use their own PKI with MCP tunnels on Claude Platform (research preview); the setup component's certificates meet them automatically.